If nobody in a Claude Enterprise organization has configured a retention period, no retention-based expiry applies to its conversations or projects, and Claude keeps them indefinitely. Time-based deletion begins only after a custom period has been saved. The feature that changes this default is custom data retention controls, which only users with the Primary Owner or Owner role can set.